**Seeing that a Claude Code Security scan began**

Starting a Claude Code Security scan leaves an entry in the Compliance API's list of activities (`GET /v1/compliance/activities`). The entry ties the new scan to its parent project through a pair of tagged IDs: the scan's own ID is in `scan_id`, while the owning scan project's ID is in `scan_project_id`. To pick out scan starts among other records, look for the type `claude_code_security_scan_created`.